**Do I have to archive an MCP tunnel's certificates first?**

*My MCP tunnel has a few certificates on it. Should I loop through and archive them separately when I archive the tunnel with the Claude API, or do they get handled?*

They get handled. Calling `POST /v1/tunnels/{tunnel_id}/archive` in the Claude Tunnels API archives every non-archived certificate on that tunnel as part of the same operation, so one request covers the tunnel and its remaining certificates. The flip side is that this is irreversible: once the tunnel is archived, those certificates are archived along with it and there is no undo. The endpoint is in research preview, may change without a deprecation period, and requires the `anthropic-beta: mcp-tunnels-2026-06-22` header.